**Compaction is switched on in my Rust agent, but the compaction blocks vanish from the conversation by the next turn. Where do they go?**

Look at how you carry the reply forward. If you extract `message.text()` and rebuild the assistant turn from that string, the compaction blocks are lost, because the text doesn't include them. With the compaction beta (`compact-2026-01-12`) in the Claude API Rust SDK, append the whole message instead. Declare `params` as `mut`, pass it by reference, and reassign it:

```rust
let message = client.beta().messages().create(&params).await?;
println!("{}", message.text());
params = params.add_message(message); // keeps compaction blocks
```

Using `message.text()` for display is fine. It just shouldn't be what goes back into the history. The general rule for `add_message` still applies: don't add a reply that is empty, refused or cut off in a tool call.